By default, Claude Desktop on 3P opens the system browser when a user signs in to the organization's identity provider. That path needs a loopback redirect URI registered at the provider: `http://127.0.0.1/callback` for Microsoft Entra, or the form with a port, `http://127.0.0.1:<port>/callback`, in the general case. The alternative path hands the sign-in to the OS Microsoft Entra broker. The two paths correspond to the values `browser` and `broker` of a single enum, supported since version 2.7032.0, which the app lists as "Identity provider sign-in flow" and the configuration calls `inferenceIdpAuthFlow`.